Structured outputs are a feature of the Claude Agent SDK, available in both TypeScript and Python, that lets a developer fix the exact shape of the data an agent returns. The agent is not restricted while it works: it can call whatever tools the task needs, over multiple turns. At the end of the run, the developer receives JSON that has been validated against the schema they supplied. If validation fails repeatedly and the retry limit is reached, the run ends with an error in place of the data.